**I have a folder of test cases for my Claude Code plugin. What actually runs them, and how much control do I get?**

The shell command `claude plugin eval` runs an existing eval suite, meaning a set of realistic prompts with pass/fail graders. It needs Claude Code v2.1.269 or later. You steer it three ways. The target argument picks the plugin and the cases. The `--allow-tools` option grants any tools the cases need beyond the read-only set. The remaining options set run count, models, cost, and output.

```bash
claude plugin eval . --allow-tools Write Edit
```

Keep in mind that each eval run and each judge-scored grader is a real model call made with your credentials, so it counts against your plan's usage or your API bill.